**Q: Designing a job queue with a "fail immediately" path. Which client-side (4xx) statuses from the Claude API belong on it?**

Six belong there unconditionally, because none of them is retryable:

- 400 `invalid_request_error`
- 401 `authentication_error`
- 402 `billing_error`
- 403 `permission_error`
- 404 `not_found_error`
- 413 `request_too_large`

The remaining 4xx status, 429 `rate_limit_error`, is the only one that can be retried, and it needs a branch of its own. A 429 caused by too many requests goes back into the queue for a retry. A 429 caused by a monthly spend cap is not retryable, so it joins the other six on your immediate-failure path.